**Q: My agent fetches a really long web page and only seems to get through the beginning. Can WebFetch continue from further down? I'm on the Claude Agent SDK for TypeScript.**

It can, from version 0.3.290 onward. That release of the Claude Agent SDK for TypeScript added an optional `offset` field to the WebFetch tool's input, meant for reading on through long pages. A follow-up WebFetch call can include `offset` to continue further into the page. The field is optional, so a WebFetch input that leaves it out is still valid. If your installed SDK is older than 0.3.290, upgrade to get the field.